Requests through an MCP tunnel in Claude Enterprise can be pulled away to someone else's tunnel client, where they may fail. A person doing this with a single credential can't read what the requests contain, since the TLS session from Anthropic to the organization's proxy blocks reading in that case, though it doesn't block the diversion. The one credential needed is a connect token, which authenticates a tunnel client's outbound connection.